Expiration for API keys and Admin API keys was introduced in the Claude Console on July 8, 2026. When creating a key, the creator picks a preset, a custom duration, or **Never**. If the key's lifetime is at least 7 days, Anthropic emails the creator before it expires. Keys that already existed were unaffected. The Admin API's List API Keys reports each key's expiration in `expires_at`.